A law school clinic supervisor has edited a plugin's files and wants to know whether the change is sound before submitting it for review.

The `anthropics/claude-for-legal` repository follows the same conventions that `anthropics/claude-plugins-official` enforces in CI (automated checks), and its `CLAUDE.md` asks contributors to run the equivalent checks locally before opening a PR. The check it calls the source of truth is schema validation with `claude plugin validate`:

```bash
claude plugin validate .claude-plugin/marketplace.json
for d in */; do [ -f "$d/.claude-plugin/plugin.json" ] && claude plugin validate "$d"; done
claude plugin validate external_plugins/cocounsel-legal
```

The first line validates the marketplace manifest. The loop validates every top-level directory that contains `.claude-plugin/plugin.json`. The last line covers the vendor plugin, CoCounsel, which sits one level deeper under `external_plugins/`.